A streamed Messages API tool call identifies its tool by a name like `lookup_project_status`, while the person waiting is better served by "Looking up project...". A Python app can bridge the two with a lookup from tool names to user-facing phrases, plus a function of its own that puts a string on the status line shown during the wait. One way to name them is `STATUS` for the dict and `on_status` for the function:

```python
STATUS = {"lookup_project_status": "Looking up project..."}
on_status(STATUS["lookup_project_status"])
```